Self-managed GitLab support in Claude Tag, where Claude works in an organization's channels, depends on network reachability. The GitLab connector, which gives Claude access to the GitLab API through a personal access token, works with a self-managed instance when that instance can be reached from the public internet. An instance that lives on a private network and has no public address can't be connected in an Anthropic-hosted environment. Admins who run their own GitLab server should confirm that it is publicly reachable before adding the connector.